While Claude works through a slow test suite, Owen wants to spend the time on another task, but he keeps clicking back every few minutes to see whether the run is done.

The Claude desktop app makes that checking unnecessary. When a session in the Code tab finishes a task and Owen isn't currently viewing that session, the app sends a notification through his operating system. He can switch to a different session in the sidebar and return when the notification arrives. The condition matters: it's sent for sessions that he isn't viewing at the time, so the one he is watching doesn't qualify.

One exception applies. If the session belongs to a project, Owen gets that project's notifications instead of this OS notification.